# Worked example: a repository that is both a project and a Claude Code plugin

A team's repository builds an application and also acts as a Claude Code plugin marketplace. It has two git submodules, `vendor/tool` and `vendor/build-kit`, and its one plugin sits at the marketplace root (the directory containing `.claude-plugin/`):

```json
{ "name": "formatter", "source": "./" }
```

Everyone runs Claude Code v2.1.295 or later, where a root plugin receives either every submodule or none. Each case below changes one thing from the first.

**Case 1: only the application's build uses the submodules.** Nothing in the plugin points into them, so Claude Code fetches neither.

**Case 2: a script under `bin/` mentions `vendor/tool`.** A submodule's path written in a file under a component directory, or in a config file, counts as a pointer. Claude Code fetches both submodules, including `vendor/build-kit`, which nothing referenced. The result would be the same if a root component directory such as `skills/`, `hooks/`, or `bin/` pointed into a submodule, if a committed symbolic link did, or if a path did in the marketplace entry, `plugin.json`, `.mcp.json`, or `hooks/hooks.json`.

**Case 3: someone adds `SKILL.md` at the root.** The whole repository now counts as one skill's directory, Claude Code can't tell which submodules hold plugin files, and it fetches both. It does likewise when it can't read `.gitmodules`, the marketplace file, or one of the plugin's config files.

**Case 4: a user adds the marketplace with `--sparse`.** Claude Code checks out just the named directories and fetches no submodule. Setting `sparsePaths` on the marketplace's source has the same effect, and this case also holds for versions before v2.1.295.